The spec for a robotics manufacturer's internal catalog says that every artifact Claude created in claude.ai should link back to the conversation behind it. The developer intends to build those links by reading each message's `artifacts` array.

One kind will not fit that design. An artifact that Claude creates in a chat can be a code artifact, whose ID has the prefix `cart_`. The Compliance API's Get chat messages endpoint does not put code artifacts in `artifacts`, so walking through chats never turns them up there.

A different Compliance API endpoint, List code artifacts, returns them. It does not identify the chat that each one came from, however. The catalog therefore needs two inputs: `artifacts` entries, which belong to a known chat, and code artifacts, stored without a chat link.

Get chat messages is available to Claude Enterprise organizations with a Compliance Access Key holding `read:compliance_user_data`.